The Windsor.ai for Organic Traffic plugin for Claude reaches beyond Google Search Console. Its marketplace listing says it reports Google Analytics 4 (GA4) sessions, engagement and key events from organic search and AI assistants, by landing page. It also lists Bing search performance, taken from Bing Webmaster Tools, and keyword rankings and backlinks from tools that include Semrush, Ahrefs and SE Ranking.